# How to configure Claude Desktop on 3P with an AWS named profile

The named-profile approach to Amazon Bedrock suits developers who already use the AWS CLI. Each device needs AWS CLI v2 and a pushed `~/.aws/config`.

1. **Open the configuration window.** On an evaluation device, choose **Developer > Configure Third-Party Inference…**, set **Inference provider** to **Bedrock**, select the **Cloud vendor profile** credential kind, and enter an AWS region such as `us-west-2`.

2. **Name the profile.** Fill in **AWS profile name**, for example `claude-desktop`. The field sets `inferenceBedrockProfile`, a string available since version 1.2581.0, which selects the AWS named profile that supplies inference credentials.

3. **Point to the AWS files if they are elsewhere.** `inferenceBedrockAwsDir` (**AWS config directory**, a string, also since 1.2581.0) is the folder with the AWS config and credentials files. Its default is `~/.aws` when no bearer token is set, so fill it in only for another location. Use regular files rather than links, give them a folder of their own, and keep any `credential_process` program in a place where the user cannot write.

4. **Set the CLI location if you need to.** Claude Desktop looks for the `aws` executable on PATH when `inferenceBedrockAwsCliPath` is unset. To choose a specific executable, enter its absolute path in **AWS CLI path**. This string key has existed since version 1.13576.0.

5. **List the models.** Add Amazon Bedrock inference-profile IDs such as `us.anthropic.claude-sonnet-5` to `inferenceModels`. A named profile makes this step mandatory, because the app auto-discovers Claude models from the account only with a bearer token or credential helper.

6. **Export and deploy.** Click **Export** for a `.mobileconfig` file (macOS) or a `.reg` file (Windows), then deploy it with MDM.